An equipment installer is on a job in Chicago when the customer tells her the work will run one day longer. Her hotel checkout and her flight home are now both a day too early. With Otto Travel, a business travel plugin in the Claude marketplace, she can fix this by asking in the conversation. The plugin's listing names the changes it handles: rescheduling or rebooking a flight, extending a hotel stay by a night, and cancelling. Two of the listing's example prompts match her case: "Otto, extend my Chicago hotel one more night" and "Have Otto move my Thursday flight to Friday". Had the job been called off instead, she could ask Otto to cancel; the plugin's tools include `cancel_booking`.